**Q: Could someone paste a full working toolset entry in PHP for Claude Managed Agents? I want `auto` permissions and no internet tools.**

This value goes in the `tools:` array of `$client->beta->agents->create()`. It needs PHP SDK 1.0.0+ (older versions require `type:` on most `::with()` calls), and all five classes come from `Anthropic\Beta\Agents`.

```php
BetaManagedAgentsAgentToolset20260401Params::with(
    defaultConfig: BetaManagedAgentsAgentToolsetDefaultConfigParams::with(
        permissionPolicy: BetaManagedAgentsAutoPolicy::with(),
    ),
    configs: [
        BetaManagedAgentsWebFetchToolConfigParams::with(enabled: false),
        BetaManagedAgentsWebSearchToolConfigParams::with(enabled: false),
    ],
)
```

`defaultConfig` carries the permission policy, while `configs` disables `web_fetch` and `web_search`. One obligation comes with `auto`: a tool call can pause for approval, and your session event loop has to answer it. Reply `deny` on unattended runs, and never reply `allow` to every paused call.